**Q: New to Claude Code here. The sandbox blocked a website and I chose "always allow". Does that only count for the project I had open?**

It counts for all of your projects. Claude Code 2.1.359 (January 5, 2027) changed "always allow" for a site that the sandbox blocked so that the choice is saved in your user settings. Because it is stored there, the allowance holds in every project you work in, including ones other than the project where the prompt appeared.

Keep that reach in mind when the prompt comes up: picking "always allow" for a site in one repository also allows it in your other repositories. You can confirm which version you have with `claude --version`.